A founder who does her own selling is choosing between two prospects. The first was mentioned once in the press. The second is hiring for roles related to her product, has just announced funding and shows a jump in website activity. She wants a rule for comparing them.

The Common Room plugin's signals guide, a reference file in its account-research skill, states one as an interpretation principle: "Signal clusters > single signals." A cluster is several signals pointing in the same direction, and the guide holds that this is much stronger than any individual signal. For the second prospect, hiring suggests a growing team with budget, funding suggests new budget is likely available, and the website spike suggests an active research phase. Those three agree, so they outweigh the first prospect's lone press mention, which is a good hook for outreach.